# Pairing session: two developers add OpenTelemetry to a C# invoice service that calls Claude

**Priya:** Our invoice service uses the Anthropic C# SDK, and I want to see its calls as spans, the timed operations in a trace. What is the least I can write?

**Tom:** Build a tracer provider, which is the object that collects spans, and give it the console exporter so each span is printed.

```csharp
using Anthropic;
using OpenTelemetry;
using OpenTelemetry.Trace;

using var tracerProvider = Sdk.CreateTracerProviderBuilder()
    .AddSource("com.anthropic.sdk.csharp*")
    .AddConsoleExporter()
    .Build();

AnthropicClient client = new();
```

**Priya:** Is that asterisk a typo?

**Tom:** No, keep it. The name to subscribe to is `com.anthropic.sdk.csharp*`, asterisk included.

**Priya:** We make a warm-up call to Claude at startup. Where does this block go relative to it?

**Tom:** Above it, if you want the warm-up traced. The provider has to be registered before the first call you want spans for.

**Priya:** We also start spans of our own from `new ActivitySource("MyService")`. How do those relate to the SDK's?

**Tom:** Make the SDK call while one of your spans is open. You then get three levels: your span holds the SDK span, and the SDK span holds the Claude API span. That containment is what ties API spans to your traces.

**Priya:** Does the provider need to know about `MyService`?

**Tom:** It does. Subscribe to that name too, beside the SDK's:

```csharp
using var tracerProvider = Sdk.CreateTracerProviderBuilder()
    .AddSource("com.anthropic.sdk.csharp*")
    .AddSource("MyService")
    .AddConsoleExporter()
    .Build();
```

**Priya:** So this version replaces the first one, and it still goes ahead of the warm-up call.

**Tom:** Right, one provider with both names.